A "summarize this chat" button in a home brewing forum's assistant resends the whole conversation with one extra instruction. It is a simple call that names no backup models, so its author left off the beta opt-in used by the main chat. The button fails only on chats where another model once took over.

Those chats contain a `fallback` block, which Claude API server-side fallback inserts at a handover between models. The API accepts that block only with a `server-side-fallback` beta, even on a request that doesn't set `fallbacks`. The summary call therefore needs the beta header, `server-side-fallback-2026-07-01`, whenever the history holds such a block. Stripping the block is not a safe shortcut: it should stay where it appeared, and a request that sends thinking from both sides of it is rejected when it is missing.